**What does "This plugin uses a source type your Claude Code version does not support" mean? Is the plugin broken?**

The message points at your Claude Code version. Marketplaces are the catalogs Claude Code installs plugins from, and a plugin's entry in one uses a source type, such as `github`, `npm` or `archive`. Here the entry uses a type that the version you're running can't fetch, so the install stops and adds `Update Claude Code and try again.`

Do what it says: update Claude Code, then repeat the install, for example with `/plugin install <name>@<marketplace>` in a session or `claude plugin install <name>@<marketplace>` in your shell.